**Pointing a Claude plugin at your own tools**

A company's tools may differ from the ones a plugin ships with. The `finance` plugin in Anthropic's knowledge-work-plugins repository, for example, lists Snowflake, Databricks, BigQuery, Slack and Microsoft 365 as its connectors, meaning its links from Claude to outside tools via MCP servers. When a team needs those links to match the stack it really uses, the repository's README calls the change "Swap connectors" and directs it to a single file inside the plugin's folder:

```
plugin-name/.mcp.json
```

Editing that file redirects the plugin to the team's own tool stack.